`report-template.md` supplies the HTML template, CSS and Chart.js configuration for the S&P Global plugin's `earnings-preview-single` skill. Claude must create charts with its pre-built helper functions and must not write custom inline Chart.js code. In order, the six helpers below draw Figures 1, 2, 3, 5, 6 and 7:

```js
createRevEpsChart(canvasId, labels, revenueData, epsData, revLabel)
createMarginChart(canvasId, labels, grossMargins, opMargins)
createRevGrowthChart(canvasId, labels, growthData)
createAnnotatedPriceChart(canvasId, labels, prices, earningsDates, ticker)
createCompPerfChart(canvasId, labels, datasets)
createPEChart(canvasId, companies)
```